Current Vaadin documentation and API lookup are available to users of the Vaadin Skills plugin through a connection to mcp.vaadin.com. That address belongs to the hosted Vaadin MCP server. The plugin, which is listed in the Claude marketplace for building Vaadin 25 applications with Java/Flow, includes this server and shows it under the name Vaadin among its contents.